An agent orchestrator starts a dozen subagents, and each one asks every connected server for its list of tools again. The developer behind it also maintains code that stores an identifier per server, resends it on each request, and guesses which servers remember things.

All three chores come from Model Context Protocol (MCP) sessions, and SEP-2567 (created 2026-03-11, Final status) removes them. Under the sessionless design, MCP clients become simpler. They no longer track or resend session identifiers such as `Mcp-Session-Id`, and they need not determine whether a given server is stateful. Caching list endpoints such as `tools/list` becomes safe, so her subagents can reuse one result across what used to be session boundaries.

Cross-call state moves into explicit handles, server-minted identifiers that the model carries in tool arguments. This holds for the new protocol version; a server that has not migrated stays on the older one.